In a garden-design app, a homeowner watches the agent lay out a vegetable bed, then decides on native wildflowers and taps "Not that." The work stops as intended, yet the agent never asks what went wrong or begins another layout. The developer had expected the halt itself to register as feedback.

With Claude Managed Agents (beta), the `user.interrupt` event is not something the agent reads as a message. The agent just halts mid-task. To redirect it, send a separate follow-up `user` event that explains what to do instead. In this TypeScript example, `sendMessage` is the app's own helper that posts a `user.message`:

```ts
await client.beta.sessions.events.send(sessionId, {
  events: [{ type: 'user.interrupt' }],
});
await sendMessage(sessionId, "Drop the vegetable bed and plan native wildflowers instead");
```

If the session is paused at its budget, the interrupt is ignored and a `user.message` returns a 400.